**`canUseTool` return values in the Claude Agent SDK**

The `canUseTool` callback (`can_use_tool` in Python) is the function an application passes in its query options to receive Claude's tool approval requests. It returns one of two response types, allow or deny, and each SDK language has its own form for them:

| Response | Python | TypeScript |
| - | - | - |
| Allow | `PermissionResultAllow(updated_input=...)` | `{ behavior: "allow", updatedInput }` |
| Deny | `PermissionResultDeny(message=...)` | `{ behavior: "deny", message }` |

Python uses two result classes, while TypeScript uses a plain object whose `behavior` field carries the decision.